Diego, a business analyst, used to copy flowchart text out of Claude's replies into another tool to see the picture. His colleague Ines, a developer, kept running short of room because her terminal stayed on screen.

For third-party (3P) deployments, which use the organization's own model provider, Claude Desktop v5.11492.0 (2026-11-12) addressed both. It added Mermaid diagrams for `mermaid` code blocks, in replies and in Markdown file previews, across Chat, Cowork and the Code tab. Diego now sees the diagram in the app when a block is marked `mermaid`.

The same release added a Minimize button to the Terminal, Browser and side chat panes in the Code tab, which Ines clicks to put her terminal away. The Browser pane has the button only with `builtinBrowserEnabled` on.